**Slow shell commands in a firmware agent**

Owen's firmware agent compiles images through the bash tool, and every multi-minute build leaves the agent silent. He would like to acknowledge the command immediately and report the build output later.

Async tools on the Claude API provide that pattern, but calls to Anthropic-schema client tools, the bash tool among them, can't be async. The fix is a custom tool for the slow commands, listed in `tools` alongside the wait tool that lets Claude pause:

```json
[
  {
    "name": "build_firmware",
    "description": "Build one firmware target. A build takes minutes.",
    "input_schema": {
      "type": "object",
      "properties": { "target": { "type": "string" } },
      "required": ["target"]
    }
  },
  { "type": "wait_20261101", "name": "wait" }
]
```

When Claude calls `build_firmware`, Owen's loop returns a `tool_result` with `status: "running"` right away and sends the outcome as a second result once the build ends.